Turning thinking off, or capping it with a fixed token budget, is not possible on Claude Sonnet 5.6, Claude Opus 5.6 or Claude Opus 5.5. The Claude API answers with status 400 when these models receive `disabled`, and likewise when they receive `budget_tokens`, as in the older-model form `thinking: {type: "enabled", budget_tokens: N}`. The fix is to remove the `thinking` parameter or to send the one value they allow, `thinking: {type: "adaptive"}`.